# Decision Guide: Which `code-quality` Component Fits the Job

The sample Claude Code plugin `code-quality`, from the plugin-structure skill in Anthropic's plugin-dev plugin, keeps each command and agent in its own Markdown file. Its `commands/` directory contains `lint.md`, `test.md` and `review.md`, and its `agents/` directory contains `code-reviewer.md` and `test-generator.md`. The guide below matches three needs to three of those files.

**You want automated linter findings.** Look to the `lint` command. It directs Claude to detect the project type and installed linters and run them, naming ESLint, Pylint and RuboCop as examples. Results are split into critical issues that must be fixed, warnings that should be fixed, and optional style suggestions. Each one comes with a file path and line number, a description and, if available, a suggested fix.

**You want to know whether tests pass and what is untested.** The `test` command fits. It has Claude identify the framework (Jest, pytest, RSpec, etc.), run every test, build a coverage report and point out untested code. Afterward it offers to fix failing tests, generate missing tests through the `test-generator` agent, or update documentation to reflect test changes.

**You want a judgment on changed code.** The `code-reviewer` agent covers bugs, security, performance, standards compliance and test coverage. It moves from an initial scan to line-by-line analysis of changed code, then evaluates context, compares against best practices and prioritizes recommendations. Per file, it reports an overall assessment, critical issues to fix before merge, important issues, suggestions and positive feedback.